Suppose a developer edits a Claude app's prompt to stop duplicate lookups, and the eval run comes back cheaper. Is the edit proven? Only if the tool-call count also dropped, because fewer tool calls is what the prediction implied. Cost-reduction searches formalize this as the mechanism adoption gate: whatever cause was predicted for a saving has to be visible in the measured data before the candidate change can be adopted.